**Giving one project its own variables**

Ingrid's test scripts for a shop app read two variables, and she reminds Claude to set them in every conversation. In the Code tab of Claude Desktop (Claude Code in the app), a saved local environment, a selector entry recording where Claude runs, can hold them. This requires the current layout.

She selects **New environment**, then **Your computer** or **Local**, or hovers over an existing environment and clicks the gear icon. Under **Environment variables** she enters one `KEY=value` per line:

```
NODE_ENV=development
SHOP_REGION=eu
```

She selects **Done** if it appears, saves with **Create environment** or **Save**, and starts a new session from that environment.

Only sessions started from it get the variables, and dev servers don't. For a variable Desktop sets itself, such as `API_TIMEOUT_MS` or `ANTHROPIC_BASE_URL`, Desktop's value can replace hers.